Section 2 of Anthropic's Linked Identity Terms sets two duties for a developer who offers signing in with Claude, the beta sign-in option for MCP connectors. The developer must present both a privacy policy and terms to the person before creating an account for them. Section 2 also says when the developer must delete Sign-In Data, a term that covers details such as name and email address.